An analytics team lets a Claude agent tidy old data-pipeline scripts, removing dead jobs and opening pull requests. Their grader reads the conversation log and rewards confident, well-explained messages. Meanwhile, reviewers grumble about sprawling diffs that no score reflects.

Grading the transcript on whether the agent said the right things is the weakest signal for agents. It belongs only to process guardrails: did the agent ask before deleting a job, and did it avoid leaking a secret? Whether the work succeeded is decided by programmatic checks on the end state, meaning what the agent left in a disposable workspace, such as passing tests.

The reviewers' complaint falls to a third grader. Readability, minimality and the quality of the PR description are matters of taste that end-state checks can't see, so a model judge is reserved for them.